# Types Behind a Browser Action in the Claude API

The beta Messages reference of the Claude API describes a browser action through a small family of types. An input type lists what one call carries, and a config type holds overrides for that action. The `hover` and `javascript_exec` actions illustrate the arrangement.

## Input types

`BetaBrowserHoverInput` has two fields. The first, `target`, is a `BetaBrowserClickTarget` and says where to act, given as either a viewport coordinate or an element reference. The second is `tab_id`.

`BetaBrowserJavaScriptExecInput` also has two fields. Its `text` field is a string containing the JavaScript to execute in the page context, where the code has access to the DOM, to `window` and to the page's variables. Its other field is again `tab_id`.

In both inputs, `tab_id` is optional, accepts a string or null, and identifies the tab to act on. Leaving it out means the active tab is used. A minimal input for each action can therefore consist of one field:

```json
{ "target": { "type": "coordinate", "x": 40, "y": 200 } }
```

```json
{ "text": "window.innerWidth" }
```

## Config types

Overrides are defined action by action. `BetaBrowserHoverConfig` belongs to `hover` and `BetaBrowserJavaScriptExecConfig` to `javascript_exec`. The keyboard actions have `BetaBrowserKeyConfig` for `key` and `BetaBrowserHoldKeyConfig` for `hold_key`, and `left_click` is covered by `BetaBrowserLeftClickConfig`. In each of these names, the action appears between the `BetaBrowser` prefix and the `Config` suffix.